**Q: I already know the exact URLs I want Claude to read, so I don't need it to search for anything. What does it cost to have Claude pull those pages in?**

Use the web fetch tool, which the Claude API offers at no additional cost. There is no fee per fetch. What you pay is the standard token price for the fetched content that ends up in the conversation context, billed at your model's normal rates.

This is where fetch differs from the web search tool, which charges $10 USD per 1,000 searches in addition to tokens. Fetching is not free overall, though: a large 100 kB documentation page comes to roughly 25,000 tokens, so the size of the pages drives your bill.